**Two odd symptoms, maybe one cause?**

*Claude API with extended thinking. Cache hits went to zero partway through a conversation, and separately, adjusting effort leaves the thinking unchanged. Are these connected?*

Both lead to `budget_tokens`, the fixed thinking budget, although the fixes point in different directions.

Zero cache hits mean the value changed mid-conversation. It is part of the cached prompt, so a new number makes the cached messages miss. Hold one value for the whole conversation.

Thinking that ignores effort means you are turning the wrong setting. With extended thinking the budget determines the depth of thinking, so `budget_tokens` is what to adjust.

Taken together, pick the depth you want before the conversation begins, and change it only between conversations.